**Client-side tool search in "Tool search with embeddings"**

The Claude Cookbook recipe "Tool search with embeddings" implements its tool search client-side, meaning that the developer's own Python code performs the search. The code uses semantic embeddings, produced with the `sentence-transformers` package, to discover relevant tools dynamically based on task context. Readers who finish the recipe should be able to build this kind of search themselves and take a Claude application from dozens of tools to thousands.